**A channel override affects only the setting it names**

An override in Claude Tag is a value stored at a nearer level than the one it replaces. Because each setting is inherited on its own, an override leaves the others flowing down. This payload for Update Slack Channel in the Claude Tag API (beta, Claude Enterprise only) turns Claude on in a workspace where it is off:

```json
{"settings": {"enabled": true}}
```

A channel that stores no `model` of its own keeps using the workspace's `model`.